The `paused` status of an agent on a self-hosted Claude Managed Agents server means that the agent refuses new work until someone unpauses it. It doesn't mean that the idle time of the agent's sessions is frozen. That time can go on adding up for as long as the pause lasts, so a pause by itself doesn't shield a `/workspace` volume, where a session keeps its files, from idle cleanup. An administrator can reset the idle time with a no-change update session request just before unpausing.